The endpoint `GET /v1/memory_stores/{memory_store_id}/memories` in Claude Managed Agents (memory stores are in beta) gives identical behavior under `agent-memory-2026-07-22` and under `managed-agents-2026-04-01`. With either beta header, the store's memories arrive in a stable order defined by the server, and `path_prefix` and `depth` work alike. Send just one of the two, since combining them on a memory store request returns a `400` error. On Amazon Bedrock, that one header is `managed-agents-2026-04-01`.